**Q: Our C# audit tool flags every Claude Tag channel with a `null` setting as "unconfigured", and the list is huge. Are all those channels broken?**

Not necessarily, because `null` can mean inherited. In the Claude Tag API (beta, Claude Enterprise organizations only), Get Slack Channel returns stored values when you send it without `include_inherited`. A setting that the channel inherits isn't stored on the channel, so the JSON shows `null` for it.

The parameter's name depends on the SDK: `IncludeInherited` in C# and Go, and `includeInherited` in Java and PHP. Check whether your tool sets it.

If the audit needs to know whether Claude is on in a channel, don't infer that from stored values. Read what applies in the channel instead.